**`session.status_idle` in a session with async tools**

`session.status_idle` is the Claude Managed Agents event that reports a session going idle, and `session.status_idled` is the matching webhook. In a session created with async tools (`async_tools={"type": "enabled"}`), neither is a dependable signal that a tool call needs an answer. The session remains `running` as long as any other work can continue, so the idle might never come for a call that waits on the client. Answer each call when its tool-use event arrives.